**Q: More little hover effects everywhere means a more delightful interface, right? I was about to ask Claude Opus 4.5 to animate every button and card.**

Anthropic's sample `<frontend_aesthetics>` system prompt argues for concentration instead. It does want animation used for effects and micro-interactions, but it rates a single, carefully staged page load, with elements revealed one after another through `animation-delay`, above many scattered small effects. The motion instruction in full:

```text
- Motion: Use animations for effects and micro-interactions. Prioritize CSS-only
solutions for HTML. Use Motion library for React when available. Focus on high-impact
moments: one well-orchestrated page load with staggered reveals (animation-delay)
creates more delight than scattered micro-interactions.
```

It settles the tooling question too. Plain HTML pages should get CSS-only animation as the first choice, and React projects should use the Motion library, on the condition that it is available.